When a run throws halfway, the TypeScript worker behind a farmers-market directory skips its last line, the one that shuts the browser. The worker has Claude confirm stall opening hours on vendors' sites, and its cleanup needs to happen on failures too.

In the SDK browser toolset (beta), the tool runner never closes the driver, the object operating the browser. The TypeScript pattern is to construct the driver with `new`, run and iterate inside `try`, and close in `finally`:

```typescript
import Anthropic from "@anthropic-ai/sdk";
import { ExampleBrowser } from "example-browser-provider"; // made-up provider

const client = new Anthropic();
const browser = new ExampleBrowser();
try {
  const runner = client.beta.messages.toolRunner({
    model: "claude-opus-5-6",
    max_tokens: 1024,
    tools: [browser],
    messages: [{ role: "user", content: "Open example.com and tell me its heading." }]
  });
  for await (const message of runner) {
    console.log(message);
  }
} finally {
  await browser.close();
}
```

`ExampleBrowser` is an invented name. A real provider's driver class and package take its place.